"State the expected loss too" is an instruction to Claude in the Change Playbook of the ad-manager skill, part of Anthropic's small-business plugin. Whenever a proposed ad change saves money, the owner is also to be told what it gives up. The playbook's example is pausing a campaign: saving USD 1,400 also stops roughly 12 leads a month. Its reasoning is that an owner who only hears the saving will be angry in three weeks.